**The gear icon on a role's Models tab**

On the Models tab of a Claude Enterprise custom role, a gear icon appears next to a model. Clicking it lets an admin choose an effort level, which becomes the cap on what the role can select for that model. The cap is set per model. It is also optional: a new role whose model settings haven't been configured can use any effort level. The Models tab is under Organization settings > Roles, next to Connectors.